# Troubleshooting Claude Code: "Refusing to send credentials to non-https token endpoint"

**Symptom.** The browser sign-in for a remote MCP server succeeds, and then Claude Code reports:

```text
Refusing to send credentials to non-https token endpoint 'http://192.168.1.50:8123/oauth/token'. OAuth token requests MUST use TLS (localhost / *.localhost / 127.0.0.1 / ::1 are exempt).
```

`/mcp` shows the text under the server's menu, and `claude mcp login <name>` prints it after `Couldn't complete authentication for "<name>":`. The same refusal happens each time Claude Code refreshes that server's token.

**Cause.** The token endpoint is the address that receives OAuth token requests. On the v2 MCP runtime, Claude Code's default is to send a token request only when that endpoint is served over HTTPS or sits at one of four exempt addresses:

* `localhost`
* `*.localhost`
* `127.0.0.1`
* `::1`

An endpoint that uses `http://` at any other address makes Claude Code stop before the request goes out.

**Version check.** Before v2.1.348, an `http://` token endpoint at `*.localhost` was refused as well.

**Preferred fix.** Serve the token endpoint over HTTPS. One way is to place the server behind a reverse proxy or tunnel that terminates TLS, and to configure the server so that it advertises the `https://` address.

**Workaround that leaves the server unchanged.** Start Claude Code with `MCP_SDK_GENERATION=v1` and sign in again. The token request can then go over plain HTTP. This carries two risks: credentials can cross the network unencrypted, and a sign-in to any of your servers can continue past the issuer check, which compares the `iss` value in the authorization redirect with the issuer in the server's metadata. HTTPS on the endpoint avoids both risks and is the fix to prefer.